**Pricing a moderation backlog that mixes short posts and very long threads**

A forum operator wants to review a backlog through the Message Batches API, which handles Messages requests asynchronously and charges 50 percent of standard Claude API prices on input and output alike. Rates are quoted per MTok, meaning per million tokens, and the figures below already include the discount.

The backlog has two parts:

- 20,000 posts, each a 500-token prompt with a 50-token reply: 10 MTok in, 1 MTok out.
- 40 threads, each a 150,000-token prompt with a 5,000-token reply: 6 MTok in, 0.2 MTok out.

Claude Haiku 5.5 has two batch rates, chosen by prompt length. Prompts up to 100,000 tokens cost $0.05 / MTok input and $0.25 / MTok output. Prompts over 100,000 tokens cost $0.25 / MTok input and $1.25 / MTok output.

- Posts: 10 × $0.05 + 1 × $0.25 = $0.75
- Threads: 6 × $0.25 + 0.2 × $1.25 = $1.75

The total is $2.50. Pricing the threads at the short-prompt rate would have given $0.35, a fifth of the correct figure.

Next, the operator prices the posts alone on other models, assuming equal token counts:

| Model | Batch input | Batch output | Posts |
| --- | --- | --- | --- |
| Claude Haiku 4.5 | $0.50 / MTok | $2.50 / MTok | $7.50 |
| Claude Sonnet 5.6, 5.5 or 5 | $1 / MTok | $5 / MTok | $15.00 |
| Claude Sonnet 4.6 | $1.50 / MTok | $7.50 / MTok | $22.50 |

Claude Haiku 4.5 and these Sonnet models each list one batch rate, so the split by prompt length here concerns Claude Haiku 5.5 only.